A dialect boundary separates Flink SQL on Confluent Cloud from the SQL of open-source Apache Flink. When the working directory is a Confluent Cloud Flink workspace, which is one of its listed use cases, a skill for Claude can write and debug the SQL while enforcing that boundary. That skill is `confluent-cloud-flink-sql`, included in the Streaming Skills Plugin.